# Worked example: a spend analyst role in Claude Enterprise

An Owner on a Claude Enterprise plan wants an analyst to study Claude usage and cost without changing the subscription. The Owner builds a custom role, assigns it to the analyst's group, and sets the analyst's role to "Custom." On the Permissions tab, every area takes one of three levels: "No access" hides it, "Can view" is read-only (Analytics excepted), and "Can manage" is full read and write access including view.

**Billing: Can view.** The analyst sees plan details, seat counts, invoices, billing addresses, and usage spend. The Owner considers also letting the analyst set spend limits, but that belongs to Manage, and a level cannot be split by page or setting. Manage would also allow changing seats, updating payment methods, editing billing addresses, and configuring extra usage. The Owner stays with View.

**Analytics: Can view.** This is the highest level the area offers, since "Can manage" does not exist for it. It opens usage analytics, Claude Code analytics, feature adoption metrics, and surveys. The Owner notes that the grant is not read-only. Where surveys are available, the analyst can create, close, and delete them and export responses that include each respondent's email. Where smart reports are turned on, the analyst can create, share, and delete those too.

**Identity & Access: Can view.** The organization has Smart Reports MCP (beta) turned on, so the Analytics grant lets the analyst ask Claude about usage and spend across the whole organization. Questions about individual sessions work only if an owner allows them. The analyst wants answers broken down by group, and that requires the role to have permission to view Identity & Access as well.

The remaining areas stay at "No access" and do not appear in the analyst's organization settings.